**Do I have to edit Anthropic's setup template so my analysts can open Safety Cases?**

My plan was to modify what the setup file created, or else grant read on the entire S3 bucket.

**Answer:** Neither. For customer-owned storage in Enterprise Frontier Safeguards (EFS, in beta), nothing that the setup file creates needs to change. Add these permissions to your own users' IAM policies to let them read Transcripts and Safety Cases:

- `s3:GetObject` under `transcripts/`, `review-cases/`, `review-responses/`, `review-summaries/`, and `review-notices/`
- `s3:ListBucket` on the bucket, with an `s3:prefix` condition that limits it to those five prefixes
- `kms:Decrypt` on the bucket's key

Whole-bucket read is too broad. Don't grant S3 access to any prefix beyond those five.